Work done on a Claude Free, Pro, Max, or Ultra plan falls outside Anthropic's HIPAA coverage, and so does work done in Claude Code. The arrangement that excludes them is called HIPAA readiness. It lets a HIPAA-enabled organization handle protected health information (PHI) through eligible Claude API features once a Business Associate Agreement has been signed. All four consumer plans and Claude Code are explicitly listed among the things it does not cover.